**Structured outputs: the gain and the wait**

Structured outputs is the Claude API feature that enforces a response's shape with a schema. It is the better pick over free text in two cases: when a free-text answer would come with a preamble, and when the application would have to parse that answer. The feature has a latency cost of its own to weigh against the benefit. A schema that is new, or one that has been changed, pays a one-time wait while it compiles.